**Q: What does this mean in Claude Code, and what do I do next?**

```
The model's tool call could not be parsed (retry also failed).
```

Send another message to try again. The error appears when a response says Claude is calling a tool but contains no tool call. Claude Code handles that by asking Claude for the missing tool call, up to two times. If both retries fail the same way, Claude Code shows this message and ends the turn, so nothing more happens until you write again.

The retry count depends on your version. Before v2.1.307, Claude Code retried only once before ending the turn. From v2.1.307 on, it makes up to two attempts.